The cached prefix in Claude API prompt caching follows a fixed sequence: `tools` comes first, `system` second and `messages` last. It runs from the beginning of that sequence to the block designated with `cache_control`, and that designated block is itself part of what gets cached. Caching covers this full prefix, so everything ahead of the marked block in the sequence is included along with it.